`web_search` filters its output by host when a Claude Managed Agents environment uses `limited` networking, the policy that denies access by default. Any result whose host is not matched by the environment's `allowed_hosts` list is omitted. The extreme case is a list with no hosts, as in this block:

```json
{
  "networking": {
    "type": "limited"
  }
}
```

Here no `web_search` call returns a search result, and no `web_fetch` call returns a page.